# Pull request: stop setting `fallbacks` on the closing summary call

**Background.** Our chat backend streams `claude-fable-5` through the Claude API with server-side fallback, the beta that retries a refused request on another model. Each handover leaves a `fallback` block in the assistant's `content`. This change removes `fallbacks` from the final call, which summarizes the chat.

**What the change keeps**

* *The beta.* The summary call still sends `server-side-fallback-2026-07-01`. Its history can hold a `fallback` block, and the API accepts one only with a `server-side-fallback` beta, whether or not `fallbacks` is present.
* *The block's place.* An early draft deleted `fallback` blocks so that the beta could go too. We reverted that, because the API checks the surrounding thinking against the block's position. With thinking sent from both sides, a missing or relocated block gets the request rejected.
* *History filtering.* The last `fallback` block splits a turn in two. Everything after it goes back unchanged, and what precedes it is kept or dropped by block type. Blocks precede it only when a refusal arrived partway through a stream, which can happen to us. (Requests that enable Resumable Messages follow different rules for which blocks stay in `content`.)

**What the change gives up**

Sticky routing sends a conversation's later requests directly to the fallback model that answered, with no run and no bill for the requested model, and with the turn counted against the fallback model's rate limits alone. It needs a request that sets `fallbacks`, names the same model, and opens with the same `system`, `tools` and messages. The summary call no longer meets the first condition. Sticky routing is best effort, so even our other calls can't depend on it.